**Our S2S OAuth app connects to Zoom's Whiteboard MCP gateway and `tools/list` comes back fine. That means tool calls will work too, correct?**

A successful `tools/list` doesn't establish that. According to the `zoom-mcp/whiteboard` skill in the partner-built Zoom plugin (anthropics/knowledge-work-plugins), S2S OAuth can reach the Whiteboard MCP gateway and complete `tools/list`, but tool execution must be validated separately for your app and its Whiteboard scopes. Listing the tools and running them are two checks, and you have passed only the first.

The skill's practical rule is to start with user OAuth for Whiteboard MCP unless you have already proven that your S2S app can mint and execute with the required Whiteboard scopes.